Luis is a systems analyst at a university press. His manager asked him to look over the organization's security settings in Claude Enterprise, but he is an ordinary member and isn't sure he is allowed in, or where to look.

The place is Security Center, the Claude Enterprise page that shows where an organization's security settings stand. It is found on the web, in Organization settings > Security posture.

Anthropic's Claude changelog names who can open it: Owners, the Primary Owner, and members whose custom role includes Security posture access. Luis is neither an Owner nor the Primary Owner, so the third route is the one that applies to him. Once his custom role includes Security posture access, he can open Claude on the web, go to Organization settings, and select Security posture.